Managing cloud compute infrastructure agentically, across both deployment and operations, is what one Claude marketplace listing says its plugin enables users to do. The plugin making that claim is Google Compute Engine, an MCP server for the service of the same name, found at claude.com/marketplace/plugins/google-compute-engine.